The `--overlap` flag of `axt-verify`, Anthropic's verifier for the beta Access Transparency transparency log, changes how far back `axt-verify run` begins reading the Compliance API Activity Feed. Without it, a run starts 7 days, measured by `created_at`, before the newest event that the previous run read. That overlap exceeds the feed's 2-business-day delivery time, so an event listed late or out of order still lands inside a later run's window and gets picked up.